**The `cost` command of the QuickDesign CLI**

`cost` is the QuickDesign CLI's credit-pricing command. It shows model pricing taken from the live registry. When it is given a model slug together with parameters, it computes the exact credit cost. The slug and all of the flags are optional, as the full signature shows:

```
quickdesign cost [slug] [--category <c>] [-d <sec>] [-r <res>] [--num <n>] [--json]
```